**Lab: predict the diagnosis, then repair the compactor**

This Python helper feeds a game-master bot on Claude Fable 5.1, which replays `thinking` blocks through the Claude API. Preserved thinking verifies a block only when the conversation before it is unchanged.

```python
def compact(messages, k):
    return [summarize(messages[:-k])] + messages[-k:]
```

**Step 1: predict.** Write down the three signals you expect: the `pattern` word with its `kind`, which the API's diagnosis header shares with the request-diff script `prefix_diff.py`; the script's attribution line; and the heuristic lead from `--scan`.

**Step 2: compare.** The textbook result is `compaction_summary`, kind `blocks_replaced`, with a line of the form `messages[i..j] replaced by 1 message(s)` and a scan lead on `summarize(messages[:-k])` plus `messages[-k:]`. Try several conversations. The header may say `tail_kept` or `unknown` for this same function, depending on the amount removed, so rely on the kind together with the attribution lines.

**Step 3: look for an append-only rewrite.** Many breaks have one. This break has none that keeps the tail's thinking client-side, unless the `compact-2026-09-04` beta is on and the tail sits behind an on-demand compaction block. A sliding window using that beta must summarize as well as drop.

**Step 4: pick a repair.** Without the beta, move to server-side compaction or context editing, or use simple compaction, which sends the summary and the new turn and replays nothing older.

**Step 5: if the function must stay.** Either send `drop_block`, a `prefix_mismatch_behavior` mode, from the compaction onward, or strip the tail's thinking deterministically and log the strip. The two are equivalent in effect. Never strip while a tool round is in progress. Measure the outcome and write the decision down.